`client.on()` is how every event is subscribed in the Zoom Video SDK for Web: it takes an event name and a callback that receives a payload. The Zoom plugin's singleton hierarchy guide lists four session events and three video events.

```javascript
// Session events
client.on('connection-change', (payload) => { ... });
client.on('user-added', (payload) => { ... });
client.on('user-removed', (payload) => { ... });
client.on('user-updated', (payload) => { ... });

// Video events
client.on('peer-video-state-change', (payload) => { ... });
client.on('video-active-change', (payload) => { ... });
client.on('video-capturing-change', (payload) => { ... });
```